**Memo to team leads: getting your workspace's Claude spans exported**

Our organization sends Claude API traces to OpenTelemetry destinations, which are the OTLP endpoints of our observability platforms. Here is what you can do yourself and what needs an organization admin.

First find out how the destination picks workspaces, a choice made when it was added. With **All**, your workspace is already covered, even if it was created after the destination, and so is the Default Workspace. With **All except**, it is covered unless it is among the excluded ones. With **Selected**, it has to be added. Your spans reach every enabled destination that covers the workspace where the request or session runs, so more than one may receive them.

If you hold the developer role in the organization and Workspace Admin in your workspace, you can handle a **Selected** destination alone. Open the OpenTelemetry settings page in the Claude Console, set the **Workspace** filter to your workspace, and use **More actions** in the destination's row to add or remove it. Broader edits belong to an admin, who sets the filter to **All**, clicks the destination, edits the **Workspaces** section and clicks **Save**.

Teams on Claude Platform on AWS follow other rules. That Console has no Workspace Admin role, and the IAM policy decides who manages destinations and who adds or removes a workspace. Admin API calls there are signed with AWS credentials and sent to `https://aws-external-anthropic.{region}.api.aws`. Each call may include only your AWS account's workspaces in that Region.

Afterward, run a Messages API request or a Managed Agents session in your workspace and watch the **Delivery** column. Allow about a minute for **Healthy**. If it reads **Failing**, hover for the last error and include it when you ask for help.